# Command reference card: `kubectl` checks for a Claude Enterprise MCP tunnel

All three commands below apply to an MCP tunnel stack deployed to Kubernetes in the `mcp-tunnel` namespace. Each one selects the gateway pods with the label `app.kubernetes.io/component=gateway`. The log commands then use `-c` to choose between two containers, `tunnel-client` and `mcp-proxy`. Run them in bash or zsh.

## 1. Pod readiness

```bash
kubectl -n mcp-tunnel get pods -l app.kubernetes.io/component=gateway
```

**Pass:** the `READY` column reads `2/2` for every pod listed.

## 2. Acceptance of the connect token

```bash
kubectl -n mcp-tunnel logs -l app.kubernetes.io/component=gateway -c tunnel-client --prefix --tail=-1 |
  grep -E "relay authenticated|at capacity"
```

The `tunnel-client` container records whether Anthropic accepted the connect token, one of the tunnel's tokens that an Owner creates. The pattern matches one wanted message and one unwanted message.

**Pass:** `relay authenticated` lines are present and name your routes, and the output contains no `at capacity` line.

## 3. Passage of a tool call

```bash
kubectl -n mcp-tunnel logs -l app.kubernetes.io/component=gateway \
  -c mcp-proxy --prefix --tail=-1 --since=2m | grep "request completed"
```

The `mcp-proxy` container records completed requests to your MCP servers. This command is meaningful only after a member of your organization has asked Claude to use a tool from the server's connector. Because `--since=2m` limits the output to the last 2 minutes, run it within 2 minutes of that call.

**Pass:** a line for the connector's hostname with status `200` or `202` at the time of the request.

## Order of use

Commands 1 and 2 can be run right after the install, before any connector exists. Command 3 follows once an Owner has added a connector in claude.ai. Passing the first two confirms the connection, while the domain and certificate remain unproven until the third passes.